Identifiers, timestamps and nested objects make up the sample reply that the beta Claude API gives for archiving a vault credential. The identifiers are `id` and `vault_id`. `created_at` and `updated_at` hold timestamps such as `"2026-03-15T10:00:00Z"`, while `archived_at` is shown as `null`. `auth` and `metadata` are nested objects, and `type` and `display_name` are strings. These nine fields form the example 200 response of Archive a Credential, `POST /v1/vaults/{vault_id}/credentials/{credential_id}/archive`.